The product manager at a small inventory startup kept a list of gripes from user interviews: buttons that seemed dead after a tap, blank panels while data loaded, a pause after clicking a menu item. He asked the team's front-end engineer which fixes would address these and whether any Claude plugin covered them.

The engineer pointed him to Smooth UX, Thinh Le's marketplace plugin for React and Next.js front ends. Its listing names five techniques: "every click answers (pressed, busy, done), optimistic UI with revert, content-shaped skeletons, instant route feedback and cheap motion." The dead buttons mapped to click states, the blank panels to content-shaped skeletons, and the menu pause to instant route feedback. Optimistic UI with revert means updating predictable actions right away and undoing them on failure, and cheap motion rounds out the list.